`ExtraFields` sits under the `JSON` field of a response struct in the Anthropic Go SDK and has the type `map[string]respjson.Field`. It gives access to properties in a Claude API response that the struct doesn't define. Index the map by the property name, then call `Raw()` on the entry to get the raw JSON as a string. Here `message` is a response struct such as the result of `client.Messages.New()`, and `my_field` is a placeholder name.

```go
raw := message.JSON.ExtraFields["my_field"].Raw()
```